**Questions and answers: working with the claude-quickstarts webhook-demo files**

These answers concern `managed-agents/self-hosted-sandboxes/webhook-demo/` in the anthropics/claude-quickstarts repository. The directory declares a demo agent and a self-hosted environment, which the `ant` CLI creates with `ant apply .` and whose IDs it records in the lockfile `claude-lock.json`.

*Which file defines the agent, and which part of it do I edit?*

The agent lives in `agents/webhook-demo.md`. To alter its configuration, edit the frontmatter. To alter its system prompt, edit the prose.

*A provider needs an `env_...` ID. Where do I find it?*

After `ant apply .` has created the resources, the ID is in the lockfile, under the entry for the environment's file. Extract it with `jq`:

```sh
jq -r '.resources["./environments/webhook-demo.yaml"].id' claude-lock.json
```

*What do I do with that ID?*

Follow the README of the provider you are deploying, such as `modal/` or `cloudflare-worker/`. It states where the `env_...` ID goes and explains how to start a test session.

*Why does the repository ignore `claude-lock.json`?*

Every reader of claude-quickstarts creates their own resources, so the repository ignores the file.

*Should my own project ignore it too?*

No. The webhook-demo README advises committing `claude-lock.json` in a project of your own.